A firmware engineer has pasted in logs, documentation and every related file, yet his assistant keeps confidently proposing the same wrong cause for an intermittent crash.

Lydia Hallie's July 7, 2026 article on Claude Code treats this as a signal to switch to a larger Claude model. She recommends one when the problem is genuinely hard, naming subtle bugs, unfamiliar domains and architecture decisions. It helps when the smaller model is confidently wrong no matter how much context it gets. The same applies when Claude had all the pertinent context, clearly tried, and still got it wrong.

Hallie also contrasts how the sizes handle instructions. Larger models are better at dealing with ambiguity, whereas specific instructions that direct execution are the better recipe for success on smaller models. An intermittent crash with no clear cause falls on the larger model's side.